`MockRetail` and `MockRetailMerchant` are the two mock backends of the retail example in Anthropic's anthropics/commerce-agents repository. `MockRetail`, defined in `api/mock_retail.py`, is the `StorefrontBackend` over the fixtures. `MockRetailMerchant`, defined in `api/mock_merchant.py`, is the `MerchantBackend` over the same catalog, and applied changes write back to it. Its `execute_analysis_query` serves the analysis delegate from a read-only SQLite view of the same state.